HTTP 500 Internal Server Error on the Claude API points to Anthropic's side of the exchange. Its two causes are a temporary service issue and a bug in API processing. The error is retryable, and the fix is to retry with exponential backoff, lengthening the wait after each failed attempt. If the 500 (`api_error`) persists, check [status.anthropic.com](https://status.anthropic.com).